**I'm fairly new to this, and I assumed that remembering things between conversations would be reserved for the biggest Claude models. Do I have to move up to an Opus model to get the memory tool?**

No upgrade is needed. The memory tool, which lets Claude keep files that persist between sessions, is available on all models through the Messages API. The supported list covers several model families. Among the entries are `claude-haiku-4-5-20251001`, `claude-haiku-5-5`, `claude-sonnet-4-6`, `claude-sonnet-5-6`, `claude-opus-4-8`, `claude-opus-5-6`, `claude-fable-5-2` and `claude-mythos-5-2`. You can choose a Haiku or Sonnet model for your workload and still use the `memory` tool in requests to `/v1/messages`.